**My AWS credentials come as three values: access key, secret key and session token. curl's `--user` takes two. Where does the third go when listing Claude workspace rate limits?**

It travels in its own header. Anthropic's example for List Workspace Rate Limits (a beta Claude API endpoint) on Claude Platform on AWS passes the session token as `x-amz-security-token`, while the access key and secret key go to `--user` for SigV4 signing:

```bash
--aws-sigv4 "aws:amz:$AWS_REGION:aws-external-anthropic" \
--user "$AWS_ACCESS_KEY_ID:$AWS_SECRET_ACCESS_KEY" \
-H "x-amz-security-token: $AWS_SESSION_TOKEN"
```

So all three values are sent: two through `--user` and one through the header. These options attach to a GET request for `https://aws-external-anthropic.$AWS_REGION.api.aws/v1/organizations/workspaces/$WORKSPACE_ID/rate_limits`.